Does a password-protected service need an allow rule before Claude can call it from Claude Tag? Not for the requests that a credential matches. Allow rules, called domain entries, suit services that need no credential, such as a status API. For anything that requires a key or password, add a credential to the Claude Tag Bundle instead. This guidance concerns the Claude Tag API, a beta for Claude Enterprise organizations.